Message threads started from a `compaction` block (the summary written by threshold compaction, in beta on the Claude API) keep no record of async tool calls that were running. Copying a call's turns in after the block does not make the thread accept that call's later results. Including the pre-block messages in the create request fails differently: if the block has a summary, the API serves the request but does not store it as a thread, the response gives no sign of this, and each continue request afterward returns a 404 error.